A translation service resells Claude to publishing houses, using Amazon Bedrock in some regions and Claude Models on Google Cloud (Google managed) in others. Its gateway forwards whatever customer identifier the caller supplies, and engineers sometimes route overflow traffic through a spare AWS account. Since nothing has failed, the team assumes attribution is right.

These identifiers are user profile IDs, which attribute requests to end customers. On both platforms, a call can succeed without confirming that the ID is one of the service's own profiles, so the gateway has to enforce two rules itself. First, it sends only IDs of user profiles the service created, for example by looking them up in its own records for each publisher. Second, it sends them only from AWS accounts and Google Cloud projects linked to the organization that creates the profiles. The spare account needs that link before it sends any ID.